Priya is filing a bug report about a refactoring session in Claude Desktop, and a teammate asks which release of the coding agent she was running. She opens **About Claude**, but that dialog gives the version of the desktop app itself, which is a different number.

The answer comes from the `/status` command. In the **Code** tab of Claude Desktop, where Claude Code runs, she opens a local session (one that runs on her own machine) and types:

```
/status
```

The output includes a row labeled **Claude Code**, and that row shows a version such as `2.1.286`. This is the number her teammate wants. She takes it from the session and not from her terminal, because a local Code tab session runs its own copy of Claude Code with its own version number.